A developer building a trivia-night question generator wants Claude to check facts on the web. She has already written a loop that runs her own functions and posts their output back, and she assumes that web search needs the same plumbing.

It doesn't. On the Claude API, web search is a server tool, and server tools differ from client tools in who runs them. A client tool runs in your code: Claude emits a `tool_use` block, and you send the output back in a `tool_result` block. With a server tool, Claude runs the tool internally and works the results straight into its response, with no additional user interaction. Her loop stays responsible for her own functions, such as a lookup of previously used questions, and she writes no execution code for the search.